**We run staging with `prefix_mismatch_behavior` set to `"error"`, so every history edit fails loudly there. Can I rely on that?**

There is one gap. On the Claude API, `"error"` mode returns a 400 when a replayed `thinking` block fails the prefix check, meaning that earlier content changed. It does not catch an edit made in the same request that switches down to an older model unable to read those blocks. The model check runs first and drops the blocks, so the request returns 200 and reports only `model_binding_mismatch`.

The edit has not been forgiven. It stays in the history and is hidden for that one request. In a conversation that came down from Claude Fable 5.1, it surfaces on the next Claude Fable 5.1 turn, as a 400 in `"error"` mode.